**Q: In the expansion plan from Claude's employment-legal plugin, where do I find the questions to take to our CFO, tax advisers and HR team?**

They appear in two parts of the plan produced by the international-expansion skill (employment-legal plugin, Anthropic's claude-for-legal repository). Under "EOR vs. Entity", where EOR stands for employer of record, you get the Step 2 framing: a table, a PE (permanent establishment) risk flag if applicable, and questions for the CFO and tax.

Under "Who needs to be looped in — and what to ask them", the plan lists the Step 3 questions for tax counsel, for Finance / Payroll and for HR / Total Rewards, each shown with its number of questions. Outside counsel comes last, and its entry carries the full briefing request drafted in Step 4.